Data points, statistics, historical series, and forward-looking figures about markets can be retrieved in Claude by asking a quantitative question in plain language. The Euromonitor Passport connector provides this, drawing on market intelligence from Euromonitor International. One condition applies: the numbers cover only those industries and geographies that fall within the Passport subscription held by the person asking.